`runner.params` on a beta tool runner in the Claude TypeScript SDK holds the conversation so far. A turn that failed mid-stream was never appended to it. A consumed runner cannot be iterated again, so a retry spreads these params into a new `toolRunner` call. Tool calls that already completed are part of the stored conversation and are not run a second time.

```typescript
runner = client.beta.messages.toolRunner({ ...runner.params });
```